No display width or height is configured when Claude controls a desktop through the toolset entry below, since coordinates refer to pixels in the screenshots that the application sends back. The entry also omits `name`, and its `configs` field is where individual actions get turned off.

```json
{
  "tools": [{ "type": "computer_toolset_20260801" }]
}
```

These rules describe the computer use toolset in the Claude API, type `computer_toolset_20260801`.